The spare phone in a veterinary scheduling startup's test drawer runs an old build of Claude for Android. One developer uses it to hunt through past chats for a reminder-message template, and a teammate asks whether an outdated app changes anything about those searches.

It does. The startup uses Claude Enterprise with CMEK, short for customer-managed encryption key, meaning its chat content is encrypted with the startup's own key. Claude for Android versions earlier than 1.261123 put chat search terms in the request URL, and text sent that way might be recorded in logs the key doesn't cover.

The developer should update Claude for Android to 1.261123 or later, which keeps chat search terms out of the URL. The update addresses chat search. Boxes that find projects, artifacts, or members by name, including the side menu's search panel, send their terms in the URL as a separate case.